Lucia builds a desktop assistant for real-estate agents. She hard-coded what each connected server can do, and her table goes stale whenever a server changes.

In Model Context Protocol (MCP) version 2026-07-28, clients discover a server's tools (operations a language model can invoke) by sending a JSON-RPC `tools/list` request, which supports pagination and caching. This example omits the `_meta` fields that every request MUST include:

```json
{
  "jsonrpc": "2.0",
  "id": 1,
  "method": "tools/list",
  "params": { "cursor": "optional-cursor-value" }
}
```

The example result in the MCP specification contains `"resultType": "complete"`, a `tools` array holding the tool definitions, `"nextCursor": "next-page-cursor"`, `"ttlMs": 300000` and `"cacheScope": "public"`. Lucia replaces her table with this request, pages through long lists with the cursor, and uses the operation's caching support.